**Volume graph or ingress/egress graph: a comparison**

Two of the fixed chart shapes in `references/charts.md`, the charts reference of the claude-tag-oncall plugin, deal with quantities of traffic or events. They answer different questions and carry different markings.

| | Volume graph | Ingress/egress graph |
|---|---|---|
| Question | "how big is the incident", "did the fix help", "is traffic back to normal" | A traffic, bandwidth, saturation or cost question at a boundary |
| Subject | The one metric that the incident moved, over time | Flows in and out at a region pair, cluster edge, load balancer or third-party API |
| Time marking | Labelled vertical lines at onset and at each mitigation or deploy | The spike window |
| Reference line | The threshold, labelled, in the metric's own unit | The quota or capacity limit, labelled, where one exists |

The reference lines mean different things. On a volume graph, the threshold is the monitor's threshold or the target that the team holds the signal to. On an ingress/egress graph, the line is a limit, and it is drawn because headroom is usually what people are asking about. It is also conditional: it appears only where such a limit exists.

Layout differs as well. A volume graph follows a single metric. An ingress/egress graph places inbound and outbound traffic on the same panel in the same units, either bytes/s or requests/s, which makes asymmetry between the two directions visible. If the question spans several boundaries, each boundary gets its own panel.